Checkout on a ticketing website started failing overnight, and Natalia Haddad, the developer on call, keeps switching between her monitoring dashboard and her coding session. She would rather ask about the failures in ordinary sentences while her code stays in front of her.

The Sentry plugin for Claude Code is meant for this. It brings error monitoring and debugging directly into Claude Code by connecting to the user's Sentry environment. Once connected, Natalia can do three things through natural language queries: analyze production errors, investigate stack traces (the chain of calls recorded when an error occurs), and identify patterns across issues.

One way in is the plugin's `/seer` command, which takes a question in plain language:

```
/seer What are the top errors in the last 24 hours?
```